**Q: I'm a developer pulling content through the Google Docs API. Am I right that the API skill in Automations.app's Google Docs plugin for Claude is about reads rather than writes?**

That's right. The skill is google-docs-api-read-planning, part of the Google Docs Skills - Automations.app plugin in the Claude marketplace. Its stated job is to plan or debug authorized Google Docs API reads, and the plugin's overall description calls this area "read-only Docs API planning." The listing names three topics that the skill includes: tab traversal, suggestions view and export boundaries. The description specifies that the reads are authorized ones.